An order record with a billing address and a shipping address can define the address shape once under `$defs` and point to it twice with `$ref`. A status limited to a few values takes `enum`, a fixed value takes `const`, and subschemas combine through `anyOf` or `allOf`. Fields may be strings, integers, numbers, booleans, nulls, arrays or objects. All of this falls within what structured outputs on the Claude API support when holding Claude's output to a JSON schema. References cannot be used to build a recursive schema, which is unsupported.